**Q: How did Hostinger's team rate Claude against other models when building their site builder?**

Favorably, by the team's own account. Dainius Kavoliunas, Head of Product for Hostinger Horizons, said: "Quality-wise, versus other models, we were blown away by the detail and scope of what Claude makes possible from a single API call." Horizons is Hostinger's AI-powered website and web app builder. The Hostinger team also found that Claude's ability to understand complex, multi-step instructions allowed them to deliver results with near zero technical overhead for users. These are Hostinger's assessments as reported in Anthropic's case study, which names neither the specific Claude model version nor the other models in the comparison.